A museum's developer runs a Rust program on his laptop that submits a few thousand exhibit captions to Claude for rewriting. He expects to watch it finish over lunch, but it is still working when he has to close the machine, and the only reference to the job lives in the program's memory.

A batch in the Claude Message Batches API can take up to 24 hours to process. For that reason, the ID returned at creation should be stored. In the Claude API Rust SDK it is `batch.id`:

```rust
let batches = client.messages().batches();
let mut batch = batches.create(requests).await?;
println!("Created {}", batch.id); // store it: a batch can take up to 24 hours
```

Here `requests` is his collection of `BatchCreateRequest` entries. He saves the ID to a file or database straight after `create` returns, because `retrieve`, `results` and `cancel` each take that ID.